**Permissions (Claude Agent SDK)**

Permissions in the Claude Agent SDK control which tools the agent can use. They address a different question from partial message streaming, which is switched on with `include_partial_messages` in Python or `includePartialMessages` in TypeScript. Streaming lets an application observe tool calls, such as `Read`, `Bash` or `Grep`, as they start, receive input and complete. Deciding what the agent may use in the first place is the job of permissions.